The field `usage.output_tokens_details.thinking_tokens` joined Messages API responses on May 27, 2026. Its number stated how many of the billed output tokens were extended thinking, and no beta header was needed to receive it. Streaming had one restriction: the breakdown appeared only on the final `message_delta` event. In the illustration below, the count is an example value.

```json
{
  "usage": {
    "output_tokens_details": { "thinking_tokens": 512 }
  }
}
```